Coming from Java, an architect named Amara is sketching a small family of classes for Anthropic's Python SDK. She has questions about naming the shared parent, forcing children to fill in a method, and stopping callers from mixing up arguments.

The `CLAUDE.md` guide in anthropics/anthropic-sdk-python has a convention for each. Base classes are named `BaseX`, not `XBase`, like `BaseClient` and `BaseAPIResponse`. An abstract member is declared with `@abstractmethod`, not with a body that raises `NotImplementedError`. Constructors of internal helpers with several arguments are keyword-only, so that arguments can't be swapped by position.

A fourth convention depends on visibility. Public classes declare their attribute types above `__init__`, while an internal class can just assign attributes in `__init__`. Amara renames her parent class to start with `Base`, adds the decorator, and makes her internal helper's constructor keyword-only.